The cataloging tool of a secondhand bookstore runs on EKS, and its author assumes that she must hunt down the cluster's public signing keys and hand them to Anthropic. She most likely does not.

With Workload Identity Federation on Claude Platform, the tool exchanges its cluster-issued JWT for a short-lived Claude API token. A registered issuer's `jwks.type` defaults to `discovery`. In that mode Anthropic fetches

```
<discovery_base or issuer_url>/.well-known/openid-configuration
```

reads `jwks_uri` from the document, and downloads the key set (JWKS) from that address.

This mode fits any identity provider that serves a standard OIDC discovery document on the public internet. Most managed providers support it, including EKS, GKE, Cloud Run, GitHub Actions and Entra ID. She sets the optional `discovery_base` only if the discovery URL differs from `issuer_url`.